**Where is the switch for citations in the Anthropic C# SDK?**

*I want Claude's answer to point back to passages in the document I send. I've been hunting through `MessageCreateParams` for a request-wide flag. Where do I enable this?*

Look at the document block. Citations, which link text in Claude's answer to the passage it cites, are enabled per document in the Anthropic C# SDK. Set the `Citations` property of the `DocumentBlockParam` to a `CitationsConfigParam` with `Enabled = true`:

```csharp
new DocumentBlockParam
{
    Source = new PlainTextSource("The grass is green. The sky is blue."),
    Citations = new CitationsConfigParam { Enabled = true },
},
```

That block goes in the user message's `List<ContentBlockParam>`. When the response arrives, the references appear in the `Citations` property of the returned `TextBlock` objects.